"Use only the files provided; do not look anything up online," reads the prompt of a 3D-printing shop's assistant for adjusting slicer profiles. The developer would prefer that online lookup simply not be available.

In Claude Managed Agents, tool availability is part of the agent definition. The `agent_toolset_20260401` entry in `tools` takes a `default_config`, such as a permission policy, and a `configs` array with settings for individual tools by name. Setting `enabled: false` on `web_fetch` and `web_search` disables those two. With the TypeScript SDK:

```ts
const agent = await client.beta.agents.create({
  name: "Slicer Profile Assistant",
  model: "claude-opus-5-6",
  system: "You adjust slicer profiles for 3D prints.",
  tools: [
    {
      type: "agent_toolset_20260401",
      default_config: { permission_policy: { type: "auto" } },
      configs: [
        { name: "web_fetch", enabled: false },
        { name: "web_search", enabled: false },
      ],
    },
  ],
});
```

A session is then created with a reference to this agent's ID.